How long until one running Claude Managed Agents session sees a memory that another self-hosted session changed? There's no set answer: the change arrives only once both sessions have synced. Syncs are triggered by tool activity, not by a clock. Any sandbox tool call counts, whether a custom tool, `read`, or `bash`, and whether or not it touches a memory file. After each such call, the worker syncs if the sync interval has passed. Self-hosted memory stores are in beta.